Searching the Java SDK for a separate "approve" method has cost the developer of a genealogy research assistant half an hour. She also assumes that she must close her live connection to the Claude Managed Agents session before replying to it.

Neither step is needed. A user message and a tool confirmation (the answer to a paused tool call) are both events. Each goes into `EventSendParams.builder().addEvent(...)` and out through `client.beta().sessions().events().send(session.id(), ...)`, and that call works while the event stream is open.

```java
try (var stream = client.beta().sessions().events().streamStreaming(session.id())) {
    client.beta().sessions().events().send(session.id(), EventSendParams.builder()
        .addEvent(BetaManagedAgentsUserMessageEventParams.builder()
            .addTextContent("Sort these parish records by decade")
            .build())
        .build());

    // later, with toolUseId set to the paused tool-use event's id()
    client.beta().sessions().events().send(session.id(), EventSendParams.builder()
        .addEvent(BetaManagedAgentsUserToolConfirmationEventParams.builder()
            .toolUseId(toolUseId)
            .result(BetaManagedAgentsUserToolConfirmationEventParams.Result.DENY)
            .build())
        .build());
}
```